Reversia co-founder Anatole Rozan acknowledged a cost trade-off in choosing Claude for his company's Shopify translation platform. "It's overall more expensive than some alternatives, but we haven't found anything better to this day," he said in Anthropic's case study, when Reversia's primary translation model was Claude Sonnet 4.6. He added: "For a product where translation quality is the entire value proposition, that's what matters."